**Elicitation in the TypeScript MCP SDK and in fastmcp, compared**

Elicitation lets an MCP (Model Context Protocol) tool ask the user for structured input mid-call. The `build-mcp-server` skill in Anthropic's `mcp-server-dev` plugin gives a canonical pattern for TypeScript and another for Python's fastmcp. They differ in several places.

| Concern | TypeScript SDK | fastmcp |
|---|---|---|
| Handling missing support | Test `caps?.elicitation` on the result of `server.getClientCapabilities()` | Wrap the call in `try` and catch `CapabilityNotSupported` from `fastmcp.exceptions` |
| Asking | `server.elicitInput()` with `mode: "form"`, `message` and `requestedSchema` | `await ctx.elicit(message, response_type=bool)` on a `Context` |
| Condition for acting | `r.action === "accept" && r.content?.confirm` | `result.action == "accept" and result.data` |

The TypeScript pattern checks before asking, while the Python pattern asks and handles the exception. In both, the action runs only after an `accept` (a submitted form) whose answer is true.

Describing the form also differs. TypeScript spells out an object schema:

```typescript
requestedSchema: {
  type: "object",
  properties: { confirm: { type: "boolean", title: "Confirm deletion" } },
  required: ["confirm"],
},
```

fastmcp offers the `response_type` shorthand. It takes primitives such as `str` or `bool`, a `list[str]` that turns into an enum, a dataclass, a TypedDict or a Pydantic BaseModel, provided the type is flat:

```python
@dataclass
class ContactInfo:
    name: str
    email: str
await ctx.elicit("Contact details", response_type=ContactInfo)             # flat dataclass
```

On the way back, `server.elicitInput()` uses Ajv to validate `accept` responses against the requested schema automatically. `ctx.elicit()` returns a typed discriminated union, `AcceptedElicitation[T] | DeclinedElicitation | CancelledElicitation`.